**Swapping Mythos for Fable, or changing their version**

Trading Claude Mythos 5.1 for Claude Fable 5.1 partway through a conversation costs no reasoning, and the same holds for the Fable and Mythos pair at version 5.2 and at version 5. Raising the version is also safe, whether from 5 to 5.1, 5 to 5.2, or 5.1 to 5.2. Lowering it makes the API drop the newer version's thinking blocks for that request, with no error. Preserved thinking is the name for the rules on which thinking blocks a model can reuse.